**Q: If I type `/resume` on an SSH host and only look at the list, what gets pulled to my laptop?**

A small part of each conversation can reach it. In Claude Desktop 6.28899.6 or later on Amazon Bedrock, `/resume` lists Claude Code sessions saved on a Linux or macOS SSH host. To build that list, Claude Desktop fetches the first 64 KiB and the last 64 KiB of each session file that passes its Amazon Bedrock check, which leaves out sessions that hold another provider's reply or were ever opened under a Claude sign-in. For the folder's other session files, your device receives only four things: the name, the project folder's name, the size, and the time.